Back from a week away, a bed-and-breakfast host faces eight unanswered guest reviews. She would like to glance over the drafted replies and say yes to all of them at once.

The review-reputation skill in Anthropic's Small Business plugin is written against that shortcut. Its instruction is to approve public review responses one at a time, and it gives the reason plainly: "A batch approval on eight public responses is how a wrong one goes live." The stakes come from another point in the same skill, which is that a public response cannot be taken back.

So the host goes through the eight individually. Each draft appears together with the review it answers and ends with "Post this, edit it, or skip it?" She makes a separate decision about each reply.